Noor writes a tool for a coworking space that fetches one member by ID and always answers in JSON. She wants clients to know the result's shape in advance and to see that the tool changes nothing.

`example_get_user`, from the MCP TypeScript SDK v2 example in Anthropic's mcp-builder skill (anthropics/skills repository), declares `outputSchema: UserSchema`, a Zod schema of the user's fields. Its handler encodes the ID in the path and returns the parsed user in two forms:

```typescript
const raw = await apiRequest<unknown>(`users/${encodeURIComponent(user_id)}`, {}, ctx.mcpReq.signal);
const user = UserSchema.parse(raw);
return {
  content: [{ type: "text", text: JSON.stringify(user, null, 2) }],
  structuredContent: user
};
```

With an `outputSchema`, every successful result must include matching `structuredContent`, or the SDK replaces it with an output validation error. Both example tools, this one and `example_search_users`, carry the same annotations:

```typescript
annotations: { readOnlyHint: true, destructiveHint: false, idempotentHint: true, openWorldHint: true }
```